The Print.com connector for Claude offers real-time pricing on Print.com's print products. According to Print.com, a user gets an exact price for any specific product configuration, so that a quote is accurate before the user commits to it. The price is requested in ordinary conversation with Claude, and the connector's tool list includes `get_product_price`.